**We have several linked organizations under one Claude Enterprise parent. How do I point a plugin read at Acme Engineering specifically?**

Add the `organization_id` query parameter to the Plugins API call. It accepts the linked organization's UUID or its `org_`-prefixed ID:

```
?organization_id=91012d09-e48b-438e-a489-1bebfd8fa6f9
```

Every Plugins API read made with a Compliance Access Key covers exactly one organization. If your key covers the parent and you leave the parameter out, the call reads the linked organization in which the key was created, which may not be Acme Engineering. Covering several organizations means a separate call for each. The key needs `read:compliance_org_data`, the Compliance API has to be on, and a key restricted to one organization reads only that one.